Installs and invocations of each plugin are tracked day by day in the Claude platform's beta organization Analytics API. An organization can split that activity by user with `"user_id"`, by group with `"rbac_group_id"`, or by product with `"product"`. Those three grouping dimensions make up the enumeration `BetaAnalyticsPluginGroupBy`, and the object that carries a plugin's daily activity is `BetaAnalyticsPluginActivity`.